Reviewing a pull request, a team lead at a property management company sees two entries in a list. One points to the company's own uploaded style package and one to Anthropic's PowerPoint builder, and the junior developer has labeled both the same way. She needs to know which label belongs to which.

The list is `container.skills` in a Claude API Messages request, and it names the skills (packages of expertise) for that request. As the Claude Cookbook custom skills tutorial (October 15, 2025) shows in Python, a skill you uploaded takes `"type": "custom"` and the ID returned by `client.skills.create`. An Anthropic pre-built skill takes `"type": "anthropic"` and a short ID such as `"pptx"`. Either kind accepts `"version": "latest"`.

```python
container = {
    "skills": [
        {"type": "custom", "skill_id": skill.id, "version": "latest"},
        {"type": "anthropic", "skill_id": "pptx", "version": "latest"},
    ]
}
```

Here `skill` is the object the upload returned. The tutorial passes this value to the beta call `client.beta.messages.create` with `claude-sonnet-5-5`.